**I've trained plenty of junior attorneys by handing them a stack of old memos. Does anyone at Anthropic think Claude will change that kind of onboarding?**

Mark Pike, Associate General Counsel at Anthropic, envisioned that change in the company's December 8, 2025 article on its legal team. He pictured a future in which new lawyers inherit their team's accumulated knowledge through prompt libraries and skills, which are reusable instruction files that Claude loads when relevant. A new hire would not need to read old memos to learn the house style. The hire could invoke a skill that teaches Claude to write like the team's product lawyer, or to format board minutes the way the corporate group prefers. The article presented this as Pike's vision, not as established practice.